Workspaces aren't an access boundary in Claude Models on Google Cloud (Anthropic managed). A workspace groups resources such as files and batches, but IAM roles are granted on the Google Cloud project, so a role applies to every workspace in that project. When teams need separate access, give each team its own project. Every project has its own Anthropic organization, so repeat the setup steps in each one, beginning at step 2, which enables `claude.googleapis.com` and `anthropic-managed-claude.cloudpartnerservices.goog`.